A core facility director has a great deal she wants Claude to know: instrument manuals, a billing procedure and a few personal preferences. She is reluctant to load all of it into each conversation and asks which options cost space all the time.

Three things take up room in Claude's context window in every chat: the system prompt that Anthropic writes, her own global instructions, and memory notes. A skill, which holds instructions for one kind of job, takes up little room until it is used. Files in a folder also take up little room until used, with one exception: files in a Claude project, where Claude can read all of them in every chat.

She can therefore keep her short preferences as global instructions, make the billing procedure a skill, and store the manuals on a connected cloud drive or in a folder on her computer.